**Exercise: predict the installation setting each member gets**

In the Plugins API for Claude Enterprise, an organization-owned plugin can have an organization-wide installation setting and separate settings for groups. Dana belongs to the pilot group and Lee does not. Work out each person's effective value after every step.

**Step 1.** The organization-wide value is `not_available`. An admin sends `POST /v1/organizations/plugins/{plugin_id}/installation_settings/{target}` with the group's `rbac_group_` ID as `{target}` and gives the group `available`.

**Step 2.** The pilot ends, and the admin runs this Python SDK code:

```python
client = anthropic.Anthropic()

setting = client.organization.plugins.installation_settings.update(
    "organization",
    plugin_id="plugin_01Hq3vX8kZcN2mB7pR4tY9wL",
    installation_preference="required",
)

print(f"plugin_id: {setting.plugin_id}")
print(f"installation_preference: {setting.installation_preference}")
```

**Step 3.** The admin sends `DELETE` to the path from step 1, again with the group's ID.

**Step 4.** Months later, the admin removes the organization-wide setting.

**Answers**

1. Dana is on `available` and Lee is on `not_available`. This is the pilot state, in which only group members get the plugin; `auto_install` is another value a pilot group could be given.
2. Lee moves to `required`, while Dana stays on `available`. A group's setting takes the place of the organization-wide value for its members and is not combined with it. This call also ends the plugin's inheritance of its marketplace default.
3. Both are on `required`. With its own setting gone, the group follows the organization, which is why this deletion comes right after the organization-wide change.
4. Both get whatever the marketplace default is, because removing the organization-wide setting returns the plugin to that default.